A Slack member invites Claude to a channel, and Claude Tag responds only with a notice that an admin has blocked it there. An @-mention gets that same notice, and beyond it Claude neither reads nor responds in the channel. Had this been a Slack Connect channel (shared with another company), not even the notice would appear. The cause is a channel name matching an entry in **Blocked channel patterns**, which overrides invites. Some Enterprise Grid setups are an exception where the block can't be counted on.